PHP's named parameters, written as `name: value` in a call, are the mechanism that the Anthropic PHP SDK uses for optional arguments. The SDK has one firm rule about them: a parameter that has a default value must be set by name. Calls to the Claude API commonly label every argument this way:

```php
$message = $client->messages->create(
    maxTokens: 1024,
    messages: [['role' => 'user', 'content' => 'Hello, Claude']],
    model: Model::CLAUDE_OPUS_5_6,
);
```

Here `maxTokens`, `messages` and `model` are each passed with their names.